**`SSH host key has changed` in Claude Code**

`SSH host key has changed` is the clone error Claude Code shows when the git host of a plugin marketplace (a catalog of installable plugins) now has a different SSH key. It comes with a hint to run `ssh-keygen -R <host>`. This message replaces `SSH host key is not in your known_hosts file`, which is the one for a host you've never connected to and which carries an `ssh -T git@<host>` hint.